A platform engineer at a logistics company runs a gateway in front of several Model Context Protocol (MCP) servers. She notices that tool arguments now show up as HTTP headers and wonders whether the gateway can allow or deny requests by reading them alone.

SEP-2243, the MCP proposal titled "HTTP Header Standardization for Streamable HTTP Transport" (created 2026-02-04, status Final), answers no. The header values originate from tool call arguments, and an LLM or a malicious client may have influenced those arguments. Intermediaries and servers therefore MUST NOT treat the values as trusted input for security-sensitive decisions. Her gateway can use the headers to route traffic, while security decisions need checks that do not depend on what the caller wrote. SEP-2243 is preserved as a historical record of the accepted design, and the current MCP specification holds the authoritative requirements.